**`compaction_control:` and the Ruby arguments that replace it**

`compaction_control:` configured client-side conversation summarizing in the Claude Ruby SDK's tool runner. Passing it raised an `ArgumentError` in v1.74.0, where it stopped working, and the SDK for API version `2026-10-21` removes the option. Two keywords for server-side compaction stand in for it: `betas:` and `context_management:`. The trigger's `value` must be at least 50,000 tokens.

```ruby
runner = client.beta.messages.tool_runner(
  # ...
  betas: ["compact-2026-01-12"],
  context_management: {
    edits: [{type: :compact_20260112, trigger: {type: :input_tokens, value: 100_000}}]
  }
)
```